**One resource type for cloud and self-hosted environments in the Claude API**

Whether an environment is a cloud one or a self-hosted one, retrieving it by ID from the Claude API yields the same kind of object. The two kinds share a single unified Environment resource. Code that calls the beta Get Environment endpoint, `GET /v1/environments/{environment_id}`, receives this resource in either case, and its name is `BetaEnvironment`.